`DeleteMemoryStore` authorizes one route on Claude Platform on AWS: `DELETE /v1/memory_stores/{id}`, which targets the Claude Managed Agents memory store itself. Changes inside the store need the `UpdateMemoryStore` IAM action instead. That includes creating and updating memories, deleting one with `DELETE /v1/memory_stores/{id}/memories/{id}`, and redacting a version with `POST /v1/memory_stores/{id}/memory_versions/{id}/redact`. Listing memories or memory versions is covered by `GetMemoryStore`, not by `ListMemoryStores`.